**Q: How do I check that an ASM file is OK before it goes out? Any flags worth knowing?**

In the instrument-data-to-allotrope skill, from the bio-research plugin in Anthropic's anthropics/knowledge-work-plugins repository, the check is the `validate_asm.py` script. The skill tells Claude to always validate Allotrope Simple Model (ASM) output before delivering it to the user. It shows three ways to run the script:

```bash
python scripts/validate_asm.py output.json
python scripts/validate_asm.py output.json --reference known_good.json
python scripts/validate_asm.py output.json --strict
```

The first command is the basic validation of `output.json`. Adding `--reference known_good.json` compares the output to a reference file. With `--strict`, warnings are treated as errors, which suits cases that need stricter validation.